Linear and Asana offer no service accounts, so giving Claude its own identity there means setting up a user seat just for the agent and taking a personal access token from it. Sentry, Snowflake, and Datadog do have native service accounts. In those tools the admin makes one, limits it to a read-only role or to the project, and supplies its API key. Either credential then serves as the Claude Tag connector for that SaaS tool.